**I thought Claude Code retried 429s with backoff. Behind our Claude apps gateway I hit `spend limit reached` and it gave up instantly. Bug?**

No, that is the intended behavior. When a Claude apps gateway blocks a request because you have reached the spend cap your gateway operator set, it answers with a `429` response and marks that response with this header:

```text
x-should-retry: false
```

Because of that marking, Claude Code in the terminal shows the `spend limit reached` message without retrying. The gateway keeps blocking your requests until the operator raises the cap, or until the cap resets if it is above $0.